Offering Enterprise Frontier Safeguards (EFS) to your customers has beta status. EFS is the Claude Platform feature that keeps customers' safety data in a bucket that you or they hold. A company that serves Claude to its own customers gets this capability under its agreement with Anthropic. The Commercial Terms of Service and the Service Specific Terms are examples of such an agreement.